**I'm writing the heads-up email to our admins. What stops working by hand?** *We turn on Claude Tag read-only mode next week.*

Tell them that claude.ai and Slack will refuse five kinds of manual change:

1. Switching Claude on or off
2. Changing other setting values, such as instructions and the model
3. Attaching or detaching Claude Tag Bundles, which give Claude access to things such as repositories
4. Setting up or removing a channel in claude.ai's administrative settings
5. Disconnecting a Slack workspace in claude.ai

Mention that exceptions exist; the Claude Tag read-only mode rules list them, and editing what a Bundle holds is one. The mode accompanies the Claude Tag API, a beta for Claude Enterprise organizations only.